No cursor handling is needed in Python to read a Claude API listing from its first page to its last. Looping directly over whatever a `list()` method returns carries on across page boundaries until the items run out. The Anthropic Python SDK calls this auto-pagination, and it holds for any `list()` call. Reaching into `.data` misses the later pages, since that attribute contains just one page of items.

```python
all_ids = []
for batch in client.messages.batches.list(limit=20):
    all_ids.append(batch.id)
```